**Will a script get past a failed key check in the browser?**

Red text reading **Connection failed** greets an engineer at a veterinary booking service when he tests his company's encryption key in the Claude Console. He suspects a browser glitch and starts drafting a script to test the key another way.

The script would only repeat the test. With customer-managed encryption keys (CMEK), where Anthropic uses a key kept in the customer's key management service, three actions run one identical check: **Verify** in the Claude Console, **Add** on claude.ai, and the Admin API's validate call.

His time is better spent on the causes, which depend on the provider holding the key. AWS KMS, Google Cloud KMS and Azure Key Vault each fail for their own reasons, such as a key policy, an organization label or an organization tag. If no cause fits, the Anthropic account team is the contact.